A hobbyist coder knows that part of a script he wrote touches another company's trademark, and he wants to learn what a contributor agreement would expect him to say about it. Section 5, "Original Creation," of the Individual Contributor License Agreement (CLA) v2.2 for Anthropic's Claude for Financial Advisors project contains two representations. First, each Contribution is the Contributor's original creation; for submissions on behalf of others, the text points to section 7. Second, submissions include complete details of any third-party license or other restriction, including but not limited to related patents and trademarks, that the Contributor is personally aware of and that is associated with any part of the Contributions. Since he knows of the trademark, any related restriction he is aware of would have to be detailed in his submission.